**The Files API and MCP connector beyond the Messages API on Google Cloud**

The Files API and the MCP connector are listed as Messages API features of Claude Models on Google Cloud (Anthropic managed), and both also work with Claude Managed Agents there. The MCP connector is in beta. These two are examples of a wider point: some Messages API features carry over to Claude Managed Agents. For any particular feature, the details are under **Availability** on its page. The offering itself is the Claude API, run by Anthropic and reached through a Google Cloud project.